Yoonseok Yang, co-founder of Pensive, published a paper with UC Berkeley researchers at SIGCSE 2025, a top conference in computer science education. The paper showed the results of deploying the Pensive AI TA (AI Teaching Assistant) in a CS1 course at UC Berkeley with 800 students. "Pensive significantly increased student satisfaction, collaboration, and question volume," Yang said in Anthropic's case study on the Claude-powered platform.